The Value vs Effort Matrix in the roadmap-update skill of Anthropic's Product Management plugin plots initiatives on a 2x2 grid. Quick wins (high value, low effort) are done first. Big bets (high value, high effort) are worth the investment but need careful planning and proper scoping. Fill-ins (low value, low effort) are done when there is spare capacity. Money pits (low value, high effort) should not be done and should be removed from the backlog. The skill recommends the matrix for visual prioritization in team planning sessions and for building shared understanding of tradeoffs.